**Claude Code v2.1.261 and the Bedrock setup wizard's certificate gap**

v2.1.261 is the version to update to for certificate failures in Claude Code's Amazon Bedrock setup wizard. Before it, the credential lookup behind the wizard's model checks, with the **Use credentials already in my environment** option, still trusted only the runtime's default certificate store. Behind a TLS-inspecting proxy whose root certificate was only in the OS store, affected requests failed with `unable to get local issuer certificate`, or the wizard listed models as `unreachable`, even though inference requests succeeded.